**Q: Is there a link where I can see the trace of a Claude Managed Agents session? I'd like my PHP script to print it, but our API key belongs to a team workspace.**

Yes. A session's trace is at `https://platform.claude.com/workspaces/default/agents/sessions/{session_id}`. The `default` segment is correct only when the API key is in the Default workspace. Since yours isn't, put your workspace ID in its place.

With `$session` returned by `$client->beta->sessions->create()` in the PHP SDK's beta namespace:

```php
$workspace = 'default'; // replace with your workspace ID
echo "Trace: https://platform.claude.com/workspaces/{$workspace}/agents/sessions/{$session->id}\n";
```

The final path segment is the session ID, read from `$session->id`. Developers whose key lives in the Default workspace can leave `default` as it is.